`period` is an optional String argument of the `anthropic_beta_spend_limit` resource in the Anthropic Terraform provider. It sets the length of the window over which the spend limit resets, and `amount` caps spend within each such window. The available values are "daily", "monthly" and "weekly". Not every organization can use every period.

```terraform
period = "monthly"
```